**Q: We're a Microsoft shop and want Agent Skills in our Claude Messages API calls. Do we have to leave Foundry?**

You can stay, provided the deployment is the right kind. Microsoft Foundry has two hosting options for Claude, Hosted on Anthropic and Hosted on Azure. Agent Skills (Messages API) are GA on Hosted on Anthropic deployments, while Hosted on Azure answers the same request with a 400.

Three other features share that rule: the Files API, code execution and programmatic tool calling. Outside Foundry, all four are GA on the first-party Claude API and Claude Platform on AWS, and none is supported on Amazon Bedrock or Google Cloud Vertex AI. The model matters when you choose: on Foundry, Claude Opus 5.6 is Hosted on Anthropic only, and Claude Sonnet 5.6 has both hosting options.